**All our traffic goes through the Default Workspace. Can we just enable Enterprise Frontier Safeguards there and exempt our test requests?**

Neither half of that plan works. The Default Workspace isn't allowed to use Enterprise Frontier Safeguards (EFS, in beta), so on Claude Models on Google Cloud (Anthropic managed) you need a different workspace for it. Exemptions inside a workspace aren't possible either: once EFS is on, it covers each request that the workspace sends, whichever model receives it.

The workspace is the dividing line. Send the traffic that should be under EFS to a workspace that has it turned on, and route your test requests through another workspace that doesn't.